Claude in Chrome pulls every spec it finds on the product pages unless it is told which ones matter, and that can make the comparison table wider than needed. When several products are being compared, consider naming the priorities upfront. For laptops, a prompt might say: "I care most about: processor, RAM, storage, screen size, battery life, and weight." The extension, available on paid plans, then builds its Google Doc comparison around those specs.